The Anthropic Ruby SDK picks up a renewed `ant auth login` access token on its next Claude API request. Although the SDK doesn't renew the token on its own, it reads the new one after `ant auth print-credentials --access-token > /dev/null` has renewed and saved it. The running application needs no restart.